A developer-tools company offers Enterprise Frontier Safeguards (EFS) to its customers and has two Anthropic organizations: one serves customers, and the other is for staff. An engineer signed in to the staff one wants to peek at Anthropic's Verification Portal, just to see what connecting a cloud account involves.

That look around carries a risk. For a company that offers EFS to customers, two actions should wait: opening the portal from the internal organization, and switching to the internal organization inside the portal. Until the internal organization is linked to the one that serves customers, either action can block the link.

So the engineer stays out of the portal from the staff organization and leaves that entry in the organization selector untouched. The procedure for getting Enterprise Frontier Safeguards for your internal organization gives the order to follow, and he reads it first.